**Q: My Zoom Windows SDK callbacks seem dead. Is there a quick way to see whether my loop is actually handling any Windows messages?**

The Windows message loop troubleshooting guide in the meeting-sdk skill of the Zoom plugin (partner-built/zoom-plugin in anthropics/knowledge-work-plugins) offers a helper for this, `ProcessMessagesWithDebug()`. It empties the message queue with `PeekMessage` and `PM_REMOVE`, passes each message through `TranslateMessage` and `DispatchMessage`, and keeps a count. Output appears only when at least one message was handled, so an empty queue prints nothing.

```cpp
void ProcessMessagesWithDebug() {
    MSG msg;
    int messageCount = 0;
    while (PeekMessage(&msg, NULL, 0, 0, PM_REMOVE)) {
        messageCount++;
        TranslateMessage(&msg);
        DispatchMessage(&msg);
    }
    if (messageCount > 0) {
        std::cout << "Processed " << messageCount << " messages" << std::endl;
    }
}
```